**If Claude Opus 5.5 accepts my request after I changed an earlier message, I assume it quietly threw away the outdated thinking and didn't charge me. Right?**

No. With `prefix_mismatch_behavior` unset, a Messages request to Claude Opus 5.5 that fails the prefix check (the test that `system`, `tools`, and earlier messages are unchanged since each thinking block was produced) has two possible outcomes. The API either rejects it with a 400 error or returns no error.

In the no-error case, the failing blocks go to the model as ordinary input, and you pay for them. Claude then relies on reasoning about content that is no longer the same. Claude Fable 5.1, Claude Sonnet 5.5, and Claude Haiku 5.5 behave this way too, so code for these models should handle both outcomes.